**Q: I delete finished Claude Managed Agents resources because I thought archived ones still eat quota. Correct?**

No. Archiving tears down any live container and stops the resource counting against your workspace quotas, while keeping the record for audit and retrieval. Delete removes the record entirely, and only some resource types support it. Archive is the right call for most workflows; use delete when you specifically need the record gone, as in test cleanup. With the Anthropic Python SDK, for an existing session, environment and agent:

```python
client.beta.sessions.archive(session.id)
client.beta.environments.archive(env.id)
client.beta.agents.archive(agent.id)
```

One caution for vaults, the per-user credential containers: archiving a vault does not automatically archive its credentials, so archive the credentials first for a clean sweep.